**Which Claude spans deserve an alert**

An alert rule that fires on anything other than `OK` will be noisy for Claude's beta OpenTelemetry spans, since stream and event-stream spans normally can finish with status `UNSET`. Closing a Managed Agents event stream, for instance, is a cancel and not a success. In production, watch for two narrower conditions: failures, and messages that stopped at the token limit. Failures show as span status `ERROR`, and the token-limit case shows as `anthropic.message.stop_reason=max_tokens`.